Between 100 and 200 rows is the most that a dashboard's data table should display at once, and anything beyond that range should be split into pages with pagination. The limit applies to visible rows. It appears in the DOM (Document Object Model) performance guidelines of the build-dashboard skill, which creates interactive HTML dashboards within the data plugin of Anthropic's knowledge-work-plugins repository.